# Troubleshooting: People Aren't Submitting intent.md Files

In Anthropic's AI-native SDLC playbook (Claude Academy), a person with an idea brainstorms with Claude and saves the outcome as `intent.md`, a Markdown proto-spec. The step lists no prerequisites, yet it does rely on three pieces of infrastructure: Claude access for non-engineers, an agreed template, and a shared home for intent. Check each when submissions stall.

**Colleagues outside engineering have nowhere to brainstorm.** People who are not engineers need Claude access through claude.ai or Cowork.

**Nobody knows where the file goes.** The organization needs an intent home, a shared and version-controlled location that the product owner watches. Creating it is a one-time job for the platform or engineering team, and a technical team member has to stand it up.

**A contributor cannot write to the intent home.** The technical team member who sets up the home also decides who has write access. Review that decision knowing that many contributors will come from across the organization.

**A contributor says they don't know Git.** They do not have to use it directly. After the repository exists, Claude can commit Markdown files on their behalf from claude.ai or Cowork through a connector to the version-control system, such as GitHub.

**Drafts arrive in inconsistent formats.** Agree on one `intent.md` template, and have originators ask Claude to write up their brainstorm with it. The template can be encoded as a skill. A technical team member sets up that skill, and a lead signs off on it.